**Q: A while back, Claude Code said my claude.ai connector needed authentication. I finished the connector's authorization flow and nothing changed. Was I doing it wrong?**

You may have hit an older labeling behavior. Before v2.1.222, when claude.ai rejected the session token from your Claude Code login, Claude Code marked the connector as needing authentication. That label pointed you at the connector's authorization flow, yet completing the flow didn't resolve the state, because the rejected token was your login and not the connector's authorization.

From v2.1.222, `/mcp` shows such a connector as `session token rejected`, with the detail `claude.ai rejected the session token. Run /login, then reconnect.` The fix for that state is to run `/login` and then reconnect the connector from `/mcp`.